**Where MCP messages nest in a Claude API trace**

Under an `anthropic.mcp_tool_use` span, you find the spans for that tool use's `tools/call` request and related messages, including a cancellation. Other messages that the Claude API sends to an MCP server nest by product and timing. The Messages API places them under the request's `anthropic.messages.create` span. Managed Agents uses `anthropic.session.turn` during a turn, the turn span's own parent (when there is one) while a turn is starting, and `anthropic.sessions.create` before the session's first event. At any other time there is no parent. These OpenTelemetry spans are the API's MCP client spans.